A platform engineer at a university writes a nightly job that copies his Claude Enterprise organization's roles into an internal database. Each request brings back only 20 roles, and he wants larger batches so that the job makes fewer round trips.

The number 20 is the default page size of List RBAC Roles (`GET /v1/organizations/rbac_roles`), the beta Claude API endpoint that lists role-based access control roles. It is open to Claude Enterprise organizations only. The optional `limit` query parameter sets how many items come back per page, and it ranges from `1` to `1000`. He asks for the maximum:

```bash
curl "https://api.anthropic.com/v1/organizations/rbac_roles?limit=1000" \
    -H 'anthropic-version: 2026-10-21' \
    -H "Authorization: Bearer $ANTHROPIC_API_KEY"
```

Leaving `limit` out returns him to pages of 20.